Matching a Claude Code session in a git worktree to its project is done without opening any file in Anthropic's Theme examples plugin. The method is to request the session's folder and repository from Claude Code and search upward from the project folder for an entry called `.git`. How the project was found is recorded as a path-free line in the debug log, which is kept when Claude Code runs with debugging on. A failed background step shows up as a dim error line in the transcript, which Claude is not sent.